Directory management is an admin permission area in Claude Enterprise custom roles that has no View level. Its Manage level lets a member submit and manage directory listings, and view observability for the listings the organization has published. The Manage level of the Libraries area includes directory management as well. As an admin permission, it applies only to members whose role is set to "Custom."